**Q: We've shipped Zoom Meeting SDK features on React Native for a while and are about to add a language setting. Anything to watch for on Android?**

There is a crash risk to plan for. The Zoom plugin for Claude, in Anthropic's knowledge-work-plugins repository, includes a React Native Meeting SDK troubleshooting guide with an entry headed "Android language crash risk". Its instruction reads: "Avoid passing partial/invalid language values to `updateMeetingSetting`." Both kinds of bad input are covered, so an incomplete language value is as much a concern as one that is outright invalid. For your new feature, make sure any language value is complete and valid before it reaches `updateMeetingSetting` on Android. If you later see Android crashes around language changes, the values passed to that call are what the guide's warning points to.